In autumn 2026, an office manager at an architecture practice opened Claude inside Outlook on her Windows PC and found her earlier conversations gone. The skills she had uploaded were missing too. She assumed she had deleted something by accident and asked the firm's IT technician.

What she saw matched a known problem that Anthropic warned Claude for Outlook users about. After the September and October 2026 Microsoft 365 updates on Windows, some users were missing their chat history and uploaded skills in the Claude add-in. It affected some users rather than all, and it was reported for Windows. Anthropic was working with Microsoft to solve the issue, and in the meantime it pointed to guidance on what users and their IT teams could do. The technician's first check was whether her PC had received those Microsoft 365 updates.